Amira Learning is a small education company based in North America. Its product, Amira, is an AI-powered reading assessment and personal tutoring technology with advanced children's speech recognition. Anthropic's customer case study on the company says Amira Learning uses the Claude Platform to power key new features of this reading technology. Those features help millions of students develop reading comprehension skills and background knowledge through learning experiences that are individualized and conversational.